`docker compose down --timeout 0` is the Docker Compose command that opens the response to a suspected MCP tunnel breach on Claude Platform (research preview). It stops the tunnel stack, which is step one whenever the tunnel token, TLS keys or proxy host may be compromised.

```bash
docker compose down --timeout 0
```

Helm deployments use this command for the same step:

```bash
helm uninstall mcp-tunnel -n mcp-tunnel
```

An ordinary Compose teardown, with no breach suspected, omits the flag and runs plain `docker compose down`.